Elena manages a small product team and has three jobs for Claude this morning: a launch status check the whole team should see, notes for her own afternoon meetings, and a rollout checklist she is drafting with two colleagues. She isn't sure whether it matters where in Slack she asks.

It does. In Claude Tag, which is Claude working in a Slack workspace, the place where she tags Claude decides whose tools it uses and who sees the result.

- The launch check belongs in a **channel**, which suits shared team work.
- The meeting notes belong in a **one-to-one DM** with Claude, which suits personal tasks.
- The checklist belongs in a **group DM**, which suits shared work among a few people without creating a channel.

For the group DM she could write `@Claude draft a rollout checklist for the pricing page change.`